**When an organization cannot create new environments**

Anthropic can switch off environment creation for an organization. While that is in effect, the organization's existing environments keep working, but attempts to add one through `POST /v1/environments`, the beta Create Environment endpoint of the Claude API, are refused with a 403 status. A client recognizes this case by reading `error.details.error_code` in the body of the response, where the value is `environment_create_disabled`.